**Retiring a user's vault in Claude Managed Agents**

When an application wants to archive the vault that it set up for a user's MCP server credentials, it needs that vault's ID, a value such as `vlt_01ABC...`. The Anthropic Java SDK takes the ID directly, without a params builder in this form of the call. The operation is part of the beta Managed Agents surface and is named `client.beta().vaults().archive`.

```java
var vault = client.beta().vaults().create(VaultCreateParams.builder()
    .displayName("Alice")
    .build());

// later
client.beta().vaults().archive(vault.id());
```